Profound is a plugin listed in the Claude marketplace. The listing sums up its purpose in one line: "Pull Profound Visibility, Citation, & AI Bot Visit Data". According to that listing, the plugin lets a user access all of their Profound data directly from Claude, and it names three kinds of data: visibility, citations and AI bot traffic.